**First time touching OAuth apps in the Claude Console. We want sign-up from our connector and have never offered Claude login. The form of app matters, I gather? And how does my server prove it's the app?**

Since your product doesn't support signing in with Claude yet, create the app as a confidential client. An app of that type needs client authentication, which is how a server proves that it is acting as your app. Set it up so that it accepts your connector's authorization server.

That server has several ways to authenticate as the app. A client secret is one. Client assertions from AWS, Google Cloud or Kubernetes are others. Use this same app for both the product and the connector. Signing in with Claude is prerelease Beta Service software and might not be suitable for production use.